Zoom Billing, as laid out in the Zoom plugin's granular scopes reference (anthropics/knowledge-work-plugins), has only five endpoints listed with an `:admin` scope next to the `:master` one. Their scope stems are:

```
Get account plan information   billing:read:plan_information
Get invoice details            billing:read:invoice_details
Get billing information        billing:read:billing_information
List billing invoices          billing:read:list_invoices
Get plan usage                 billing:read:plan_usage
```

Every remaining Billing endpoint appears with a `:master` scope alone.